A product lead working on an unannounced launch searches her mailbox with Claude. Claude can't open the labeled messages, but it lists their subject lines and senders, and one subject contains the project's code name.

Her organization set a `sensitivityLabels` list on the local Microsoft 365 connector in Claude Desktop. The list blocks content carrying listed Microsoft Purview sensitivity labels, and once it's set, results of a file search or a whole-mailbox search stop showing text excerpts. Names remain visible, though. Claude can still see:

* file and attachment names in listings
* the names of OneNote notebooks and sections
* file names and email headers, such as the subject and sender, in search results

What she saw is expected behavior, and the list doesn't hide a code name written in a subject line or file name. Files are checked from Claude Desktop 2.37337.1 and email from 5.1231.0.